The Claude Security launch offer's start date depends on when an organization got Claude Enterprise. Organizations that already had it start on October 21, 2026; their first month of promotional credits ends November 21 at 00:00 UTC and their second ends December 21 at 00:00 UTC. Organizations that sign up later start on their sign-up day. The two months run whether or not the organization uses Claude Security, the vulnerability scanner in beta, and the offer closes December 31, 2026.